# Recipe: a Python worker for one work item that someone else claimed

**Use when** `ant beta:worker poll --on-work` or your own poller claims work for a `self_hosted` environment in Claude Managed Agents (beta), and a Python SDK process serves each item.

**1. Define the tools.** Inside `async with AsyncAnthropic(auth_token=environment_key) as client:`, build the worker:

```python
worker = EnvironmentWorker(
    client,
    environment_id=environment_id,
    environment_key=environment_key,
    tools=lambda env: [beta_bash_tool(env), get_order_status],
    max_idle=300,
)
```

Here `get_order_status` is an async function decorated with `@beta_async_tool`, `beta_bash_tool` comes from `anthropic.lib.tools.agent_toolset`, and `env` is the session's `AgentToolContext`. Name every tool that the agent can call, since unlisted tools go unanswered. Without `tools` (Go: `ToolsFunc`), you get the standard agent toolset.

**2. Set the wait.** `max_idle=300` means five idle minutes, and `None` disables the limit. TypeScript writes `maxIdleMs` as `300_000` or `0`. Go writes `MaxIdle` as `anthropic.Ptr(5 * time.Minute)` or `new(time.Duration)`. Idle time with a `requires_action` stop reason isn't counted.

**3. Fix the working directory.** It is the current directory unless `workdir` (Go: `Workdir`; CLI: `--workdir`) is set. The self-hosted samples use `/workspace`, where Anthropic's cloud sandboxes keep skills and repositories. For any other directory, update the agent's system prompt so Claude can locate the skill files.

**4. Call `handle_item()`, not `run()`.** `run()` never stops picking up sessions, whereas `handle_item()` (TypeScript: `handleItem()`; Go: `HandleItem()`) returns when the worker finishes with this item's session. It accepts `work_id`, `session_id`, `environment_id` and `work_secret` (TypeScript: `workId`, `sessionId`, `environmentId`, `workSecret`; Go: `WorkID`, `SessionID`, `EnvironmentID`, `WorkSecret`) and falls back to the matching `ANTHROPIC_*` variable for each omission. The CLI poller doesn't set `ANTHROPIC_WORK_SECRET`; you supply it.